**Why Claude Desktop on Linux can drop its connection after a new key is added**

On Linux, an older Claude Desktop version can switch off everything it had from a bootstrap server, the Enterprise Admin Console, or the in-app configuration window, connection included. The trigger is a key too new for that version. It takes effect when the key stands alone or sits beside nothing but app-behavior keys, the kind that set an update policy, restart window or network proxy. The place to look is `/etc/claude-desktop/managed-settings.json`.